`computed-figures.md` in Anthropic's Claude for Manufacturing plugin has a provision for sessions with no code execution, where a count can only be made by reading. The output must then say "counted by reading, not computed — verify before relying on it," both on the figures block (the table of reported numbers) and beside any figure that matters. A hand count is never presented as a computed one. The file describes this as `absent-is-not-zero.md` applied to the method rather than the data.